# Permission modes and keyboard control in Claude Code

Permissions in Claude Code are the rules that govern which actions Claude can take without asking. **Shift + Tab** cycles the permission mode in this order:

```text
auto → manual → acceptEdits → plan
```

A fifth mode, `bypassPermissions`, joins the cycle only when that mode is enabled.

Each of the four standard modes sets a different level of oversight. In auto mode, where new terminal and VS Code sessions start by default, Claude works without routine prompts, and a classifier checks actions such as shell commands and network requests. Manual mode asks before most actions that edit files, run commands or reach the network. Accept Edits mode auto-approves file edits for the rest of the session, while other actions such as shell commands still prompt. Plan mode is read-only: Claude explores, explains and proposes, but it does not edit files or run commands.

Commands offer a second route. Typing `/` opens the command menu, which includes `/plan` for entering Plan mode directly and `/permissions` for viewing or changing which tools require approval.

Two more shortcuts help with supervision in any mode. An `@` followed by a path references a file or directory in the prompt, as in `Propose a cleanup of @src/billing/`, so the request states what it concerns. **Ctrl + O** expands to the verbose, full transcript view. Every tool call, such as a file read, an edit or a bash command, appears in the transcript.

Key bindings differ slightly across terminals and IDEs.